**Q: Can Maven Bio help me keep an eye on new developments, or is it lookup only?**

Monitoring is part of it. According to its Claude marketplace listing, the Maven Bio connector enables proactive monitoring of opportunities through three kinds of signal: FDA actions, trial readouts and press releases. Two conditions define these signals. They are scoped to the entities that a monitor tracks, so what a monitor surfaces depends on which entities it follows. Each signal also carries its source, which shows where the information came from. The connector's tool list includes get_monitors and get_recent_events.